**Zero tickets is a valid result**

A new HubSpot account or a test portal can have no tickets at all with nothing wrong. Telling the user to check their connection or permissions in that situation adds noise and wears down trust. The review-reputation skill in Anthropic's Small Business plugin therefore has Claude record `HubSpot tickets: 0` in the report's Sources section and continue, flagging a connector issue only if authentication itself fails.